**The `write` config block of `anthropic_beta_bedrock_agent`**

`tools.agent_toolset_20260401.configs.write` configures the write tool in the Anthropic Terraform provider's `anthropic_beta_bedrock_agent` resource, a Managed Agents agent on Amazon Bedrock. The block has only two attributes, both optional. `enabled` is a Boolean for whether the tool is available to Claude, and `permission_policy` controls whether its calls are auto-approved or require confirmation.

```terraform
write = {
  enabled           = true
  permission_policy = { always_ask = {} }
}
```